A product researcher is writing up findings in Claude, but her two co-authors use other AI agents, and the raw material sits in Notion and Google Drive. She needs to bring both the people and the data to a single document. Docfarm, a plugin in the Claude marketplace, covers each half. It lets users invite teammates via email to view, comment on or edit documents from any AI agent they use, so her co-authors can take part from their own agents. It also lets users pull data directly into their docs from Notion, Google Drive, Dropbox, Granola, Wispr Flow or other sources. The researcher sends two email invitations and pulls her Notion and Google Drive material into the write-up.